`--max-budget-usd` is a print-mode-only flag of the Claude Code CLI that stops a run once estimated spend on API calls reaches the amount you give. Spend from subagents counts toward the cap.

```bash
claude -p --max-budget-usd 5.00 "query"
```

Claude Code checks the cap against its client-side cost estimate, and that estimate can differ from your bill. Spend can also pass the cap, so leave headroom when picking the value.